A documentary editor has an hour of interview footage and wants to read through it, find the strongest quotes, and know who said each one and when. Scrubbing back and forth through the recording is slow, and a raw wall of text would lose track of the two speakers.

Video to Text, a plugin in the Claude marketplace made by Pagespool, is built for this kind of job. It transcribes a video and returns what its listing calls "a clean, readable transcript with times and speakers." The times point the editor back to the right moment in the footage, and the speaker labels keep the interviewer apart from the subject. The transcript can come back in the chat, for quick reading, or as a file, for keeping alongside the project.